Context editing answers a problem of volume in long Claude agent loops. Such a loop might produce hundreds of intermediate results, stored as `tool_result` blocks, that were useful at the time and are no longer needed. Context editing clears them from the conversation history without a restart. In the suggested order for a high-volume agent on Claude Platform it is the third step, added once individual conversations run long enough that early results become irrelevant.